The `cold-start-interview` skill in Anthropic's commercial-legal plugin (claude-for-legal repository) gives Claude a five-step closing sequence to follow after writing the practice profile, the file describing the team's contracts practice. Claude is to:

1. Show a summary of the profile, not the whole file, and ask what it got wrong.
2. Prompt the user to connect a research tool.
3. Propose starter skills based on the pain point the user named.
4. Offer a test run on a contract.
5. Close with a note that anything answered can be changed.